**The `NT VIRTUAL MACHINE\Virtual Machines` group**

`NT VIRTUAL MACHINE\Virtual Machines` (SID `S-1-5-83-0`) is a built-in Windows group. Claude Desktop's virtual machine runs under an account in it, and the group needs the **Log on as a service** user right. When a Group Policy defines that right, its list of accounts replaces the list on each device and is not added to it. The virtual machine therefore cannot start if the policy's list omits the group. It also cannot start if a policy places the group under **Deny log on as a service**.